During a design review, a colleague shared a chart on screen and everyone discussed it by pointing: "this bar here, that dip there." Two days later Mei, a product analyst, rereads her written notes and cannot tell what the chart showed.

Granola, the AI notepad for meetings, has a feature called Snapshots that matters here. According to the Granola plugin's listing in the Claude Marketplace, with Snapshots turned on, Claude can also see the slides, charts and designs shared in the user's meetings, in addition to notes, AI summaries and transcripts.

The condition is that Snapshots is turned on. With it on and the plugin added to Claude, Mei can ask about visual material the way the listing's own example does: "What was on the roadmap slide in Tuesday's planning meeting?"